`com.anthropic:anthropic-java-mcp` is the separate Java artifact with the client-side MCP helpers, which convert between Model Context Protocol (MCP) types and Claude API types. It is added alongside the base `com.anthropic:anthropic-java` dependency. The MCP artifact requires Java 17 or later, while the base SDK supports Java 8. This Gradle example uses version 3.27.0 of both:

```kotlin
implementation("com.anthropic:anthropic-java:3.27.0")
implementation("com.anthropic:anthropic-java-mcp:3.27.0")
```